**The vendor's logs show a strange string where my key should be**

*New to vaults in Claude Managed Agents. My environment-variable credential has `header` disabled, and the service received gibberish in a header. I thought disabled locations got cleaned out.*

Nothing gets cleaned out. Inside the sandbox, the variable holds an opaque placeholder that stands in for the secret. `injection_location` lists the request parts where that placeholder is swapped for the real value on the way out. In a disabled location the placeholder is neither substituted nor stripped, so the third party receives the literal placeholder string.

With this setting, a placeholder in a header travels unchanged:

```json
"injection_location": { "header": false, "body": true }
```

The same holds in reverse for a body placeholder on a header-only credential. Enable the location where your client actually puts the key.